PR Steward handles failing checks and merge conflicts on GitHub pull requests in different ways. With a failing check, it attempts a fix when the cause lies in code that the pull request touches. With a merge conflict, it attempts to merge the base branch in and resolve the conflicts. PR Steward is an Anthropic agent in public beta on Claude's Team and Enterprise plans.